**Editing a configuration object after the session has it**

Nadia's research assistant builds one shared object that lists its tool servers and helper agents. Her shortcut was to begin a session and then push one more server into that object once a login had finished. After an upgrade, the late addition never reached the session.

Version 0.3.349 of the Claude Agent SDK for TypeScript changed `query()`, `startup()` and `prewarm()` to copy the options a session is sent. These include `mcpServers`, `agents`, settings and tool lists. Later changes to those objects are not sent.

Nadia reorders her code so that the login completes and every server, agent, setting and tool list is final before she calls `query()`. The same rule holds for her early-start paths, since `startup()` and `prewarm()` also take their copy of the options.